**I remember Anthropic's moderation code describing each category in detail. The batch version does that too, right?**

It doesn't. You're thinking of `moderate_message_with_definitions`, the single-message Python function that pairs every unsafe category with a definition. The batch function, `batch_moderate_messages`, sends Claude only a plain list of category names, one per line. Both examples call `claude-haiku-4-5-20251001`, but they format the categories differently:

```python
# batch_moderate_messages
unsafe_category_str = "\n".join(unsafe_categories)

# moderate_message_with_definitions
unsafe_category_str = "\n".join(
    f"{category}: {definition}"
    for category, definition in unsafe_category_definitions.items()
)
```

So the batch prompt contains a name such as `Privacy` alone, while the definitions prompt follows it with "Content that contains sensitive, personal information about private individuals."